**Editing an external key config with a gcloud access token**

An access token printed by the gcloud CLI authenticates the request below, which changes the display name of a CMEK external key config. `$ANTHROPIC_GOOGLE_CLOUD_PROJECT` supplies the project in the URL and `$EXTERNAL_KEY_ID` selects the config. The headers `Content-Type: application/json` and `anthropic-version: 2026-10-21` complete it. This is the Google Cloud (Anthropic managed) form of Claude's Update External Key endpoint.

```bash
curl https://claude.googleapis.com/v1/projects/$ANTHROPIC_GOOGLE_CLOUD_PROJECT/locations/global/claudeOrganization/invoke/v1/organizations/external_keys/$EXTERNAL_KEY_ID \
    -H "Authorization: Bearer $(gcloud auth application-default print-access-token)" \
    -H 'Content-Type: application/json' \
    -H 'anthropic-version: 2026-10-21' \
    -d '{"display_name": "prod-us-key"}'
```